`client.messages.create` is the Anthropic Python SDK method that sends a basic request to the Claude API. The example passes three arguments: `model` set to `claude-opus-5-6`, `max_tokens` set to 16000, and `messages`, a list holding a single entry with the role `user` and the question as its content.

```python
import anthropic

client = anthropic.Anthropic()
response = client.messages.create(
    model="claude-opus-5-6",
    max_tokens=16000,
    messages=[
        {"role": "user", "content": "What is the capital of France?"}
    ]
)
```